Priyanka maintains a Model Context Protocol (MCP) SDK and has a habit of waiting until a specification is published before writing any code. She then finds unclear wording too late to get it fixed. MCP's SEP-3398 (accepted 2026-10-14) gives her an earlier start: SDK maintainers should begin implementing as soon as a SEP, the project's formal proposal, is accepted.

The point is feedback. Early implementations and prereleases should send ambiguities and interoperability findings to the author, the sponsor, the relevant Working Groups, and the Core Maintainers while changes are still possible. Priyanka's SDK does not hold up the proposal if she runs late, because SDK implementations are not required for a SEP to reach Final status. A release-bound SEP does still need a completed reference implementation by soft freeze, 2.5 months before release.